**Q: I came across a folder called `autonomous-coding` in Anthropic's claude-quickstarts repo on GitHub. What is it for?**

That folder holds the Autonomous Coding Agent Demo, which its README describes as a minimal harness demonstrating long-running autonomous coding with the Claude Agent SDK. The harness is the set of Python scripts and prompts that run the agent session after session.

The demo implements a two-agent pattern. An initializer agent handles the first session, and a coding agent handles the sessions that follow. Working this way, the pair can build complete applications over multiple sessions. It is one of several projects in claude-quickstarts, a collection meant to help developers get started building applications with the Claude API.